# How to Review a Task 3 Valuation Before Requesting Charts

The initiating-coverage skill in Anthropic's financial-services repository (equity-research plugin) runs one task per request, so an analyst reviews Task 3, Valuation Analysis, before asking Claude for Task 4, Chart Generation. The steps below follow the skill's own requirements.

1. **Count the files.** There should be exactly one new markdown document, `[Company]_Valuation_Analysis_[Date].md`. The Excel work belongs inside the Task 2 workbook, `[Company]_Financial_Model_[Date].xlsx`, as four added tabs: DCF (discounted cash flow), sensitivity analysis, comparable companies and valuation summary. A completion summary or any additional document breaks the skill's delivery rule.

2. **Read the written analysis.** It should run 4-6 pages and cover the DCF with sensitivity tables, 5-10 comparable companies, precedent transactions if they apply, and a valuation football field. Confirm that it states a price target, a BUY/HOLD/SELL recommendation, the upside as a percentage and 3-5 key catalysts.

3. **Open the comps tab.** Look for the statistical summary giving max, 75th percentile, median, 25th percentile and min. Omitting comparable company analysis is not permitted.

4. **Open the sensitivity tab.** It should vary both WACC (weighted average cost of capital) and terminal growth across multiple scenarios, since a stripped-down DCF without sensitivity fails the skill's standard.

5. **Check the reasoning behind the price target.** The skill requires that it be researched and backed by a specific methodology.

6. **Run the handoff checklist.** Before Task 4 begins, the skill verifies four points: a price target has been determined, the valuation uses more than one method (DCF and comps at minimum), the DCF sensitivity table is complete, and the comps table carries its statistical summary.

The repository's README describes these outputs as draft work product staged for human sign-off by a qualified professional.